**Single sign-on is connected for our Claude for Government tenant, yet a new hire still can't get in. What are we missing?**

Check your routing rules. In Claude for Government, routing rules decide which organization each person joins, an organization being a group of users who share a pool of seats and a set of policies. A new person who doesn't match any rule cannot sign in until a rule that covers them is added. Take care when you edit the rules, because a rule change affects more than new arrivals: it can also move people who already have an account.